**`gateway_api_format`**

`gateway_api_format` tells the Claude Office add-in that a gateway speaks something other than Anthropic's `/v1/messages` API. It is set to `bedrock` (paths like `/model/{id}/invoke…`) or `vertex` (`…:rawPredict`) only if the gateway is a thin proxy that preserves the upstream wire format. In that case `gateway_url` points at the pass-through path, for example `https://litellm.acme.com/bedrock` or `…/vertex_ai/v1`. The format is almost always Anthropic's, which is the default for LiteLLM, Portkey and Kong.